**Why would the Message Batches API refuse `max_tokens: 0` when ordinary Messages calls take it?**

That value exists for cache pre-warming: on the Claude Messages API, a `max_tokens: 0` request writes the prompt cache at its `cache_control` breakpoints and returns with no output. Inside a Message Batches request it is rejected, for two reasons. First, pre-warming aims to lower time-to-first-token, the wait before a reply begins, and that measure does not apply to batch processing. Second, cache entries expire (after 5 minutes by default), so one written while a batch is being processed would likely be gone before the follow-up request runs. To pre-warm, send the zero-token request as a regular Messages call outside any batch.